An IT administrator at a law firm, Sam, added several services to a configuration file and assumes they now work for the lawyers. The cold-start-interview skill of the ip-legal plugin, in Anthropic's claude-for-legal repository, does not let Claude make that assumption. It draws a line between two states. A connector listed in `.mcp.json` is *available*. A connector that is actually responding is *connected*.

According to the skill, these are different, and "confusing them destroys trust." Its instruction to Claude during onboarding is "Check what's actually connected, not what's configured." So Sam's entry for Box in `.mcp.json` makes Box available, but the skill has Claude report it as connected only once a test call to that connector has succeeded.